**Where to put the settings that sign Claude Code in to a gateway**

An administrator setting up sign-in to a Claude apps gateway can choose among several managed sources on the developer's machine: a policy helper, the HKLM registry on Windows, the plist on macOS, or a `managed-settings.json` file. From any of these, Claude Code honors three gateway settings: `forceLoginMethod` when its value is `"gateway"`, `forceLoginGatewayUrl`, and `gatewayInternalNetworks`. On machines managed by Group Policy or a macOS configuration profile, most keys in the file are ignored by default, so the keys go in the policy or profile as well.